**The workspace read as a fallback**

A workspace read with inherited values replaces a channel read when the channel has no Claude Tag ID. In the Claude Tag API (beta, Claude Enterprise organizations only), you normally get a channel's `slch_` ID from a lookup by Slack ID, and in a Slack Enterprise Grid you also try the Grid's ID. If neither finds the channel, read its workspace with `include_inherited` set to `true`. A channel that isn't set up stores no settings, so it follows its workspace.